Claude Code either connects to an MCP (Model Context Protocol) server at a hosted endpoint or runs it as a local program. In a hand-written `.mcp.json` in the project root, the endpoint of an HTTP server goes in `url`, while the program for a stdio server is described by `command` and `args`:

```json
{
  "mcpServers": {
    "claude-code-docs": {
      "type": "http",
      "url": "https://code.claude.com/docs/mcp"
    },
    "playwright": {
      "type": "stdio",
      "command": "npx",
      "args": ["-y", "@playwright/mcp@latest"]
    }
  }
}
```

Both kinds of entry sit, keyed by server name, under `mcpServers`.